# Claude Platform Pricing Conditions: Questions and Answers

Anthropic's Claude Platform lists per-model rates in dollars per MTok (million tokens). Several conditions change what a request costs.

**Is there a discount for bulk work?**
Yes. Batch processing, which handles large volumes of requests asynchronously, saves 50%.

**What does it cost to keep inference in the US?**
US-only inference is available for workloads that need to run in the US. It is priced at 1.1x for input and output tokens.

**Can a developer pay for more speed?**
Fast mode is offered for Claude Opus 5.5. Anthropic states that it gives up to 2.5x faster speeds, and it is billed at 2x standard pricing.

**Which cache lifetime do the listed prompt caching prices assume?**
They reflect a 5-minute TTL (time to live). Extended prompt caching is also available.

**Does prompt length affect the rate?**
For Claude Haiku 5.5 it does, with a threshold at 100K tokens. A prompt of 100K tokens or fewer is charged $0.10 / MTok for input and $0.50 / MTok for output. Above 100K tokens, input is $0.50 / MTok and output is $2.50 / MTok.

**Does the Haiku 5.5 threshold apply to caching too?**
It does. At or below 100K tokens, a cache read costs $0.01 / MTok and a cache write costs $0.125 / MTok. For longer prompts the read price is $0.05 / MTok and the write price is $0.625 / MTok. Each Haiku 5.5 rate in the upper tier is five times its lower-tier counterpart.